**Two fields with the same value**

During code review, Darnell notices that a reply contains the same long identifier twice under different names. His teammate's script reads the shorter name, and he wonders whether that matters.

The reply comes from the Claude API's beta Delete a Credential endpoint, which removes a credential from a vault and returns a `BetaManagedAgentsDeletedCredential` object. In that object, `id` is deprecated and `vault_credential_id` is the field to use. The two never differ: `id` always has the same value, the deleted credential's unique ID (`vcrd_...`).

Darnell asks for a one-line change in the Python script, where `body` is the parsed JSON reply:

```python
# before
deleted = body["id"]
# after
deleted = body["vault_credential_id"]
```

Since the values are identical, the script's output stays the same after the switch.